Giving Claude a second custom tool in the Claude Agent SDK does not call for a second server. Define the new tool, then rebuild the existing in-process MCP server so that both tools appear in it. In TypeScript, with `getTemperature` and `getPrecipitationChance` already defined through `tool()`, you add both to the `tools` array of `createSdkMcpServer`. Python does the same with the `tools` argument of `create_sdk_mcp_server`.

```typescript
import { createSdkMcpServer } from "@anthropic-ai/claude-agent-sdk";

const weatherServer = createSdkMcpServer({
  name: "weather",
  version: "1.0.0",
  tools: [getTemperature, getPrecipitationChance]
});
```